**Handling a stop button in Go, Java, PHP, Ruby and C#**

When a web app's stop button halts a streamed Claude reply on a message thread (beta header `message-threads-2026-08-12`), the server code has one more job: end the stream, so that the thread can take another turn. How depends on the SDK. In C#, breaking out of `await foreach` is enough, because that disposes of the enumerator. Java, PHP and Ruby need a call to `close()`. The Go equivalent is capitalized, `Close`.